A skeptical reviewer never trusts published logs until he knows whether anyone touched them afterwards. Looking at the recorded support-desk run in Anthropic's `anthropics/single-agent-loop-kit` repository, under `examples/support-desk/example-run/`, he finds that its README discloses two edits made after the 2026-10-08 run.

First, the made-up retailer had a different name at the time. It was swapped for Tamberwick Home throughout, including inside the results, traces and diff. Second, the measured results and the findings drawn from them were removed from the write-up and from `plan/PLAN.md`, the plan the audit wrote. The README states that nothing else in the records was changed and nothing was rerun.

That explains why the write-up gives no scores. To see them, he can print them from the recorded logs by running this from `examples/support-desk`:

```bash
python3 ../../skill/scripts/compare.py example-run/results baseline v1
```